# Two ways to keep `/workspace` files: copying and resetting idle time (Python SDK)

Operators of self-hosted Claude Managed Agents have two separate tools for keeping a session's files around an agent pause, the state in which an agent's sessions are interrupted and new work is refused.

## Copying

A copy comes from the session's running container or pod, or from a read-only mount of its `/workspace` volume. It should be made with `tar` or another tool that leaves symbolic links unfollowed. Three habits complete the job: confirm that the copy command reported no error, read the output of `tar -tf` to see that the files you expect are present, and extract into a folder that is empty.

Copying is the step to take before archiving, because a pause doesn't protect the volumes of archived, terminated, or deleted sessions.

## Resetting idle time

The second tool addresses the idle limit. A session's idle time can go on accumulating through a pause, and a session beyond the limit can lose its volume shortly after the agent is unpaused. An administrator resets it by updating each idle or `paused` session with no changes. In Python, this loop does so for one agent's idle sessions:

```python
client = Anthropic()

idle_sessions = client.beta.sessions.list(
    agent_id="agent_local_011CYm1BLqPXpQRk5khsSXrs", statuses=["idle"]
)
for session in idle_sessions:
    updated = client.beta.sessions.update(session.id)
    print(session.id, updated.updated_at)
```

For a paused agent, run the loop only after the agent's `status.type` is `paused`, and run it just before unpausing. The terminal must point at your own server. If you authenticate with a single sign-on token, unset `ANTHROPIC_API_KEY` and set `ANTHROPIC_AUTH_TOKEN` to the token.

The loop doesn't reach the sessions of coordinators that use the agent as a subagent, because the agent's session list leaves them out.